A step change for long-running enterprise agents was how Yusuke Kaji regarded Claude Fable 5. Kaji, Rakuten's General Manager of AI for Business, reached that view after testing Claude models from September 2024 onward. Anthropic presented his reasoning on July 20, 2026, in a customer article titled "Working at the frontier: How Rakuten builds agents overnight with Claude Fable 5."